Task 4 (Chart Generation) of the initiating-coverage skill in Anthropic's anthropics/financial-services repository sets its chart requirements at 25 required charts plus 10 optional ones. It asks for comprehensive chart coverage, and the reason lies in the next step. Task 5, Report Assembly, embeds all of the charts created throughout the report, and the report requires dense visual content at a rate of 1 chart every 200-300 words.